**First week with Go here. Claude's structured output follows my map schema, but how do I turn `message.Content` into a struct I can use?**

Define a struct whose `json` tags match the schema's property names, then unmarshal the text block into it. In the Claude Go SDK, `message.Content` holds content blocks, and the JSON from a raw-schema structured outputs request arrives in a text block. Range over the blocks, call `block.AsAny()` in a type switch, and handle the `anthropic.TextBlock` case:

```go
type ContactInfo struct {
	Name          string `json:"name"`
	Email         string `json:"email"`
	PlanInterest  string `json:"plan_interest"`
	DemoRequested bool   `json:"demo_requested"`
}

for _, block := range message.Content {
	switch variant := block.AsAny().(type) {
	case anthropic.TextBlock:
		var contact ContactInfo
		json.Unmarshal([]byte(variant.Text), &contact)
		fmt.Printf("%#v\n", contact)
	}
}
```

`variant.Text` is the JSON string, so convert it to `[]byte` before passing it to `json.Unmarshal`.